**Q: I'm drafting a teardown plan for our Enterprise Frontier Safeguards bucket, and we run on Claude Platform on AWS. When can I schedule removal of the bucket and its roles?**

**A:** Don't put a removal date in the plan. On Claude Platform on AWS, a customer-owned bucket for Enterprise Frontier Safeguards (EFS, in beta) stays **Draining** after you take it off every workspace. **Draining** means no workspace uses the bucket now, but one did. On this platform you can't delete a storage destination once a workspace has used it, so the usual way of ending that status isn't available. Plan to keep the bucket and Anthropic's access to it, including its versioning, lifecycle rules, KMS key and IAM roles. Remove access only if your Anthropic account team tells you to.